A long silence followed by a whole tool parameter is what buffered streaming on the Claude API looks like: a large value is withheld until Claude finishes generating it. The alternative shows fragments from the start of the parameter, typically longer ones with fewer splits inside words, although a strict tool's input may still come late. This alternative, fine-grained tool streaming, is selected by setting a tool's `eager_input_streaming` to `true`.